Two teammates building a school-timetable assistant typed the same MCP server address separately, one on the agent and one on the stored login. One added a trailing slash and capital letters in the host. They planned a cleanup script to force identical strings.

Claude Managed Agents (beta) makes that script unnecessary for such differences. It normalizes the vault credential's `mcp_server_url` and the agent's `mcp_servers[].url` before matching: scheme and host are lowercased, and default ports and trailing slashes are stripped.

These differences still match:

- host casing
- a default port
- a trailing slash

These prevent a match:

- a different path
- a different subdomain
- a different non-default port

The teammates' two spellings therefore match. If calls fail to authenticate, they should compare the path, subdomain and port in both fields.